**`total_cost_usd` on the Claude Agent SDK result message**

`total_cost_usd` is a field of the result message, typed `SDKResultMessage` in the TypeScript Claude Agent SDK and `ResultMessage` in the Python SDK. It gives the estimated cost of all the steps of the `query()` call so far, where a step is one request/response cycle. If the call resumes a session, the session's earlier spend is counted as well. The number is a client-side estimate and not authoritative billing data. Don't use it to bill end users or to trigger financial decisions.